**Players waiting on the narrator**

In a text adventure game, Claude narrates each scene after the player types a move. The writing pleases testers, but they drum their fingers while the paragraphs come out. The developer has started trimming scenes to two sentences, which drains the atmosphere.

Fast mode on Claude Platform addresses this complaint, because it raises the rate at which a model produces output. It delivers up to 2.5x higher output speed. Two conditions apply. It is billed at premium pricing, and it works only on supported models.

The developer first confirms that the game's Claude model is on the list of models that support fast mode. Next comes the budget question: whether quicker narration justifies the premium price in production. The 2.5x figure is an upper limit, so planning should treat it as the best case.